**Push notifications for Google Drive's changes feed**

An integration may want Google Drive to notify it about activity on the changes feed, the log of modifications the user can see. The Drive API v3 provides push notifications for that feed, as recorded in the google-drive plugin's endpoint reference in the `anthropics/claude-tag-plugins` repository. Subscribing to one file's changes uses a separate call, `POST /files/{fileId}/watch`. For the changes feed itself, the endpoint is `POST /changes/watch`.

```
POST /files/{fileId}/watch   one file
POST /changes/watch          the changes feed
```